Olu builds hardware for conference centers and is adding Zoom features to a wall-mounted screen that has no web browser. His teammate Greta is separately making a bot that lives only in Zoom's team messaging. Neither project looks like an ordinary web app, and both need a way to get tokens.

The decision matrix in the Zoom plugin's OAuth flows guide (the plugin is a partner-built Claude plugin in anthropics/knowledge-work-plugins) covers both cases. A device without a browser, such as a TV, kiosk or IoT device, uses Device Flow, with this grant type:

```
urn:ietf:params:oauth:grant-type:device_code
```

Greta's case is the Chatbot flow, with grant type `client_credentials`. The matrix marks that flow as for a Team Chat bot only, so it is not the choice for Olu's screen or for general backend automation.